After a weekend away, a data engineer returns to a half-finished job of gathering Medicaid manual links state by state. She wonders where the work will pick up and how it will know when it is finished. In the fraud-detection skill of Anthropic's healthcare plugin (repository anthropics/healthcare), the loop instructions in `state-policy/CRAWL.md` settle both questions with one checklist file, `STATES.md`. At the start of each tick, meaning one pass of the loop, Claude reads `STATES.md` and takes the first row marked `[ ]`. Finished states have already been flipped to `[x]`, so the first unchecked row is the next state to handle. If no `[ ]` row remains, the crawl is done and the loop stops.